**Q: I've been burned when site conditions weren't what I priced for. How does the Small Business plugin's proposal-builder skill handle that risk on paper?**

Anthropic's skill handles it under "Assumptions", which lists the conditions that the price depends on, in customer-visible language, each with what happens if it turns out otherwise, such as an added charge or a separate quote. Its example:

```
This price assumes:
  - Roof access by the existing ladder. If a crane or lift is required, add USD 1,800.
  - Existing electrical service is adequate. If an upgrade is needed, quoted separately.
  - Work performed during normal business hours.
```

The skill's reasoning is that naming the consequence converts a dispute into a pre-agreed change order, meaning a change to the job whose handling both sides accepted in advance.